**What about features where the customer never writes a request at all and Claude just works behind the scenes?**

Three typical offerings on Claude Platform work that way, and all three are non-promptable, a classification that follows from what end customers can do. In each one the customer performs an action:

- Browsing a catalog shows product descriptions written from your product data (fixed output).
- Submitting a transaction returns an expense category from your list (fixed output).
- Making a purchase gets "Approved" or "declined" from a fraud check (limited instructions and output).

These are typical versions of each product. If your feature gives end customers more than that, classify it by what they can actually do.